**One PHP app on three machines: what `new Client()` does in SDK v1**

Consider an application that builds its Claude client with no credential argument, using v1 of the Anthropic PHP SDK (API version `2026-10-21`):

```php
$client = new Client();
```

*A laptop with profiles on disk.* No credential variable is set, so the client falls to the active profile. That is the profile named in the `active_config` file, or `default` if there is no such file. Before v1, a missing `active_config` meant that no profile was used.

*A build machine with a stale setting.* The key and token variables are unset, and `ANTHROPIC_PROFILE` names a deleted profile. Older versions passed over it. In v1 the constructor throws `Anthropic\Core\Exceptions\AnthropicException`, and an invalid profile has the same result.

*A web server behind a gateway.* The team set `ANTHROPIC_AUTH_TOKEN` for the gateway and `ANTHROPIC_API_KEY` for the Claude API. The client sends only the key, and its `authToken` property is empty. The log fills with this line:

```text
Anthropic: ANTHROPIC_API_KEY and ANTHROPIC_AUTH_TOKEN are both set. Using ANTHROPIC_API_KEY.
```

It is written by `error_log()` once per process, and on a web server that amounts to once per request. The Ruby SDK prints the same text once per process through `Kernel#warn`. Unsetting the unneeded variable ends the warning, but this server needs both values. The fix is to pass the gateway token explicitly:

```php
$client = new Client(authToken: $token);
```

A middleware then sets `X-Api-Key` and makes no `withoutHeader` call. The gateway removes its `Authorization` header before it forwards the request, because the Claude API expects one credential per request.